# Timeline: User Profiles, webhooks and data controls in the Anthropic CLI

Over five weeks in late 2026, the Anthropic CLI (`ant`) built out its support for User Profiles and several neighboring features.

**2026-10-19, version 1.43.0.** User Profiles became generally available.

**2026-10-20, version 1.44.0.** The CLI gained org webhook endpoints. It also gained user profile enforcement events.

**2026-10-21, version 2.1.0.** User profiles received enforcement status, actions and a filter. These came one day after the enforcement events of 1.44.0.

**2026-10-26, version 2.4.0.** Two other resources, External Keys and Workspaces, gained a `user_profile_id` field.

**2026-11-17, version 2.11.0.** Webhook events arrived for external key failure and for external key recovery. This release also added support for the `billing_policy` request parameter, as a beta feature.

**2026-11-24, version 2.14.0.** Google-managed data controls were added in two places: Google Cloud projects and user profiles. The release also brought support for compliance review cases, notices and items.

## Reading the timeline by topic

Webhook support came in two steps, with org endpoints and enforcement events in 1.44.0 and external key events in 2.11.0. External Keys were touched twice as well, once by `user_profile_id` in 2.4.0 and once by those events. User profiles span the whole period, from general availability in 1.43.0 through enforcement status in 2.1.0 to Google-managed data controls in 2.14.0. An installation at 2.14.0 came after every release listed here.